`fallbacks` is the list in which a Messages API request names its fallback models, a feature in beta. The C# and Go SDKs call the field `Fallbacks`. When the request targets Claude Opus 5.6 (`claude-opus-5-6`), the list must contain only permitted fallback models. An entry outside the permitted set can make the request return a 400 error.